A developer maintaining a warehouse inventory assistant wants to remove its outdated description and switch its instructions. Out of caution, his script downloads the whole configuration and resends every field, fearing that anything left out would be wiped.

Claude Managed Agents makes that unnecessary. On an agent update (`POST /v1/agents/{id}`), omitted fields are preserved. The scalar fields `model`, `system` (the system prompt), `name` and `description` are replaced when supplied. He can send only what changes:

```json
{
  "system": "You answer questions about warehouse stock levels.",
  "description": null
}
```

This body replaces the prompt, clears the description, and leaves the model, name and tools as stored. Clearing with `null` works for `system` and `description` only. The `model` and `name` fields can be swapped for new values but cannot be cleared.